For an internal dashboard, a developer at a moving company computes an "available until" date per file, giving everything that starts with `review-` the same formula. In an Amazon S3 bucket that a customer holds for Enterprise Frontier Safeguards (EFS) on Claude Platform, that formula is wrong for review summaries.

Files under `review-summaries/` match two lifecycle rules. `anthropic-efs-review-expiry` has the prefix `review-` and uses `review_expiry_days` for current versions and again for noncurrent (expired, replaced or deleted) ones. `anthropic-efs-review-summaries-expiry` uses `transcripts_expiry_days` and 3 noncurrent days. A summary expires at whichever limit is shorter. With the defaults, 2555 and 28, that is 28 days, and its noncurrent version lasts at most 3 more.

The dashboard therefore needs a separate formula for summaries. Files under `transcripts/` need one too: they expire after `transcripts_expiry_days`, and their noncurrent versions expire 3 days later.